The **Identity and access** page in the full Claude for Government admin portal is where a tenant administrator manages routing rules that match directory groups pushed over SCIM by the identity provider. Routing rules decide which organization a person lands in at sign-in. The page also has a preview tool for testing where a specific email address would land.